The complete text of a single artifact version is what a caller receives from one particular Compliance API route in the Claude API. The response holds the full text content belonging to whichever version ID was written into the request URL. The route that behaves this way is Download artifact content, `GET /v1/compliance/apps/artifacts/{artifact_version_id}/content`, and it is provided for downloading artifact version content for compliance purposes.